**The "Multiagent: coordinate a specialist team" recipe and why it splits the work**

"Multiagent: coordinate a specialist team" is a Claude Cookbook recipe, published May 3, 2026, that builds a sales proposal with Claude Managed Agents (beta) and the Python SDK. It grants that one agent holding all the tools could write the proposal. It still hands the job to three specialist subagents: a web researcher, a case-study picker and a pricing modeler. The reasons are that each role gets only its own tools, bulky reading stays out of the coordinator agent's context, and the coordinator controls the order of steps.